**Self-hosted should be able to attach everything a cloud environment can, right? I want files, a GitHub repo and a memory store on my scheduled agent.**

Only one of those three works there. In Claude Managed Agents (beta), a scheduled deployment that targets a self-hosted environment can attach memory stores. It cannot attach `file` or `github_repository` resources, because those require a cloud environment.

There is also a catch in how you add the memory store. The deployment form in the Claude Console does not currently offer memory stores for self-hosted environments, so attach yours through the API or the SDK instead of the form.